**How to install a Claude Code plugin from a marketplace**

Claude Code plugins are bundles of slash commands, agents, MCP (Model Context Protocol) servers, and hooks. They are installed from inside Claude Code itself with the `/plugin` command, which Anthropic released in public beta on October 9, 2025. Plugins installed this way work across both the terminal and VS Code.

**Step 1: Add a marketplace.** A plugin marketplace is a curated collection where developers discover and install plugins. To use one, run the following command, replacing the placeholder with the owner and name of the marketplace's repository:

```
/plugin marketplace add user-or-org/repo-name
```

**Step 2: Browse and install.** Once the marketplace has been added, open the `/plugin` menu to look through the plugins on offer and install the ones you want.

**Trying it with feature-dev.** For seeing plugins in action, Anthropic suggested a plugin named feature-dev, a multi-agent workflow that the company uses to develop Claude Code. Getting it takes two commands, run in this order:

```
/plugin marketplace add anthropics/claude-code
/plugin install feature-dev
```

The first line follows the general pattern from Step 1, with `anthropics` in the `user-or-org` position and `claude-code` as the `repo-name`. The second line installs the feature-dev plugin by name.